A wealth management associate is about to reuse growth rates and market shares that someone else calculated, and she wants an ordered list of what to test first.

The pitch-deck skill of Anthropic's Pitch Agent plugin (anthropics/financial-services) includes a verification checklist in `calculation-standards.md`, to be run before using any calculated value from source data. Its four parts are formula, input, output and consensus verification.

Formula checks confirm that projections use the compound annual growth rate (CAGR) formula `PV × (1 + r)^n`, that multiples are enterprise value (EV) ÷ metric and not reversed, that growth rates have the correct base year in the denominator, and that percentage shares sum to about 100% where applicable.

Input checks confirm that base-year figures match source documents, growth rates match the stated methodology, the number of years n is counted correctly, and currency and units are consistent ($bn vs $m).